The judge model in the end-to-end evaluation of the Claude Cookbook guide "Retrieval augmented generation" (published July 2, 2024) graded answers on substance. In the recorded run the judge was Claude 3.5 Sonnet. It marked a generated answer correct when its substance matched the reference answer, even if the wording differed or the answer added detail that contradicted nothing. It marked an answer incorrect when critical information was omitted or when the answer gave a substantively different step.